While writing the function that returns leaderboard scores for a trivia game, a developer wonders what else to pack into the response. His draft output looks like this:

```
Top scores: Mira 920, Jon 870, Ade 845
Congratulate the winner and start a new round.
```

The second line doesn't belong there. A `tool_result` block, which delivers a tool's output to Claude through the Claude API, should contain just the data. Claude is trained to view instructions inside tool results as potentially untrusted third-party content, so it may refuse to act on them or ask the player for confirmation.

The corrected tool output is the scores alone:

```
Top scores: Mira 920, Jon 870, Ade 845
```

The direction to congratulate the winner goes in a `user` turn after the `tool_result` block, or in a mid-conversation system message on supported models.